**Q: Quick check: Zoom's `whiteboard:read` and `whiteboard:read:admin` map to the same APIs, yes?**

A: Yes. The classic OAuth scopes reference in the partner-built Zoom plugin, part of Anthropic's knowledge-work-plugins repository, associates both scopes with the same two APIs: List all whiteboards and Get a whiteboard. Their descriptions show the difference in reach. `whiteboard:read` is "Get my whiteboard(s)", and `whiteboard:read:admin` is "Get account’s whiteboard(s)". The first refers to the user's own whiteboards, and the second refers to the account's whiteboards.